**We're moving our script that lists Managed Agents sessions over to Claude Platform on AWS. I assumed I'd change the hostname and keep sending my Anthropic API key as a bearer token. Is that enough?**

No, the authentication changes too. On Claude Platform on AWS, a List Sessions request (`GET /v1/sessions`, beta) is authenticated with AWS SigV4, which signs the request with AWS credentials. That replaces the `Authorization: Bearer $ANTHROPIC_API_KEY` header used against `api.anthropic.com`.

In curl, remove the bearer header and add these two options:

```bash
--aws-sigv4 "aws:amz:$AWS_REGION:aws-external-anthropic" \
--user "$AWS_ACCESS_KEY_ID:$AWS_SECRET_ACCESS_KEY"
```

The first option turns on SigV4 signing, and the second supplies the access key ID and secret access key, separated by a colon. The AWS curl request also includes the `x-amz-security-token` and `anthropic-workspace-id` headers.